The `channel-digest` command, part of the partner-built Slack plugin in anthropics/knowledge-work-plugins, tells Claude what to do when one of the channel names in the user's list can't be found. Claude is to let the user know about the missing channel and then continue with the remaining channels, so the digest of recent Slack activity still covers the channels that were located.